Crew tablets on a ferry line lose signal mid-crossing while an agent is reworking the loading plan. On reconnecting, the app simply opens a fresh feed, which leaves a hole where the outage was. In Claude Managed Agents (beta), a new stream delivers only events emitted after it opens, so a reconnect without losses combines a stream with the session's event history:

1. Open a new stream, which buffers live events while the next step runs.
2. List the full event history and collect the event IDs into a set of seen IDs.
3. Tail the live stream, skipping events that the history already returned.

The Python SDK calls are `client.beta.sessions.events.stream(session.id)` and `client.beta.sessions.events.list(session.id)`. If the session uses async tools, the app must also answer the calls in the history that still wait for its answer.